**MCP tool calls that need action from the user**

An MCP (Model Context Protocol) server sometimes needs the user partway through a tool call, and Claude Code 2.1.288 addressed two such cases on October 2, 2026. A server requesting more OAuth scope triggered a new prompt to re-authenticate. A server showing a URL prompt without being able to report completion no longer let the call proceed ahead of the browser step; Claude Code waited for "I'm done, continue".